# Design note: unattended Claude Code jobs under an organization sign-in

**Context.** A nightly job runs Claude Code with a developer's sign-in to an organization managed from the Enterprise Admin Console. That sign-in lasts up to about a month.

**Risk.** After the sign-in ends, a scheduled job or CI job that relies on it can't start Claude Code. Leaving other credentials on the machine isn't a backup, because Claude Code doesn't switch to the developer's own cloud provider account or to a provider or key in managed settings that name the organization.

**Version differences.** Before 2.1.336, Claude Code refuses at most one start and can then start without the organization's connection (the provider or gateway on the **Connection** page). Log checks also need two strings. Version 2.1.336 opens its refusal with `Claude Code did not start because your sign-in to your organization has ended`, and the current wording begins `Claude Code didn't start because your organization sign-in has ended`.

**Detecting the end date early.**

* With `claude -p` and text output, Claude Code 2.1.347 and later writes a warning line to stderr during the final 7 days.
* With the Agent SDK or JSON output, the job reads the date from `credential_expires_at`, which any result message carries.
* At a terminal, the developer can run `claude auth status --text`.

For a text-output job, capture stderr and search it:

```bash
claude -p "Summarize yesterday's failing tests" 2> claude-stderr.log
if grep -q "^Warning: your organization sign-in expires" claude-stderr.log; then
  echo "Renew the Claude Code organization sign-in"
fi
```

**Response.** When the warning appears, the developer who owns the sign-in runs `claude auth login` and selects the organization before the end date.